# Briefing: five practices for spending fewer Zoom API calls

**Subject:** the best practices in the rate-limiting guide of the partner-built Zoom plugin's rest-api skill, in Anthropic's knowledge-work-plugins repository.

The guide names five practices for easing pressure on Zoom's rate limits.

**1. Cache GET responses.** The guide's `cachedGet(path, ttlMs = 60000)` keeps each response in a `Map` under its path, along with the time it was stored. While an entry is younger than its time to live (TTL), 60 seconds by default, the stored data is returned and Zoom is not called.

**2. Use webhooks instead of polling.** Calling `GET /users/${userId}/meetings` on a 60-second `setInterval` to detect meeting status changes is the pattern to avoid. A webhook endpoint, which receives events that Zoom sends, should handle the event and answer with HTTP 200. The guide refers to zoom-webhooks for the implementation.

**3. Use list endpoints with pagination.** Requesting `GET /users/${id}` for every user costs N calls for N users. A list request costs one call per page:

```javascript
const allUsers = await zoom.request('GET', '/users?page_size=300');
```

**4. Distribute bulk creates across users.** Meeting creation is spread over several hosts because Zoom allows 100 creates or updates per user per day.

**5. Use QSS for quality data.** For Quality of Service data the guide prefers QSS, a push-based feed, to polling the Reports API. By its account, QSS streams telemetry via webhooks/WebSocket, pushes data 4-6 times per minute and drastically reduces API call volume.